The three image source types of the Claude API each fit a different situation. `base64` embeds the encoded image in the request body. `url` references an image hosted online. `file` takes a `file_id` returned by the Files API, where an image is uploaded once and referenced many times, which suits images that are used repeatedly. The choice does not exist on Amazon Bedrock or on Claude Models on Google Cloud (Google managed), where base64-encoded sources are the only ones available.